Years of accumulated source code sit in a logistics firm's monorepo, far more than Claude can take in during one conversation. An engineer wants an automated sweep for flaws and has to choose a layout.

Work larger than one context window should be split into parts, with one session or one subagent per part. Anthropic compared both layouts on an internal defect-search benchmark. Claude Opus 5.5 as orchestrator with Claude Sonnet 5.5 subagents cost about a third less than one Claude Opus 5.5 session per part at its default effort, and it scored about the same. Putting Claude Fable 5.2 in the orchestrator seat instead of Opus 5.5 cost 19% more and also scored about the same.

A sensible first trial is an Opus 5.5 orchestrator with one Sonnet 5.5 subagent per part, configured through multiagent orchestration in Claude Managed Agents and measured on the firm's own code.